**I've always configured settings ahead of the join call when using Zoom's Meeting SDK in Electron. Is that what the Zoom plugin for Claude advises too?**

Yes. The plugin's Electron Meeting SDK lifecycle guidance states: "Settings should be applied before meeting join where possible." The words "where possible" make it a preference with room for exceptions. The recommended seven-step sequence reflects the same advice. Configuring meeting parameters and settings controllers is step three, which falls after SDK initialization and authentication with an SDK JWT, and before step four, where the app joins or starts the meeting through the meeting service. The guidance is part of the partner-built Zoom plugin in the anthropics/knowledge-work-plugins repository.